Months ago, a hobbyist game developer named Lena agreed to let Anthropic use her chats and coding sessions to improve Claude. She is on Claude Max. Lately she has been speaking level-design ideas into the Claude app on her phone, and she assumes that anything she says aloud falls outside that earlier choice because she never typed it.

That assumption is mistaken. Lena is using dictation on the Claude mobile apps, which converts speech to text and prompts Claude with it as though it were typed. Because she has allowed her chats or coding sessions to be used to improve Claude, the transcribed text may be used in accordance with her privacy settings. Her voice itself is not used for training Anthropic's models. This handling applies to consumer products such as Claude Free, Pro and Max; commercial products such as Claude for Work have separate documentation.